**Finding the policy category behind a refusal**

To learn why Claude declined a Messages API request, an application needs more than `stop_reason: "refusal"`, which reports only that the decline happened. The triggering policy category is given in a separate object on the response. That object is normally `null` unless the response is a refusal. Requests with the Resumable Messages beta enabled differ, since all of their responses include the object, with a `type` equal to the stop reason. The field holding this information is `stop_details`.